**OK, I have a Managed Agents session on Amazon Bedrock and I just want to say something to the agent. What JSON do I send?**

Wrap your text in a `user.message` event, put that event in an `events` array, and post it to the beta Send Events endpoint, `POST /anthropic/v1/sessions/{session_id}/events`:

```json
{
  "events": [
    {
      "type": "user.message",
      "content": [
        {"type": "text", "text": "Summarize claim 2291."}
      ]
    }
  ]
}
```

There are two `type` fields to keep apart: the outer one, `user.message`, identifies the event, and the inner one, `text`, identifies the content block. The `events` array is applied in order and holds at most 1000 events. Sending a message also tries to start the session's sandbox if none is running.